# Changing a conversation without losing the prompt cache on the Claude API

Prompt caching on the Claude API is a prefix match. The request renders in the order `tools`, `system`, `messages`, and a change at any position invalidates everything cached after it. Editing a tool definition therefore forces a full rebuild, and editing the system prompt discards the system and messages caches.

Three invalidating changes have a cache-preserving form: tool definitions, system prompt content and `effort` (the setting at `output_config.effort`). In each case the top-level request stays untouched, and the change goes into a system message inside `messages[]`, after the cached prefix. Each form is gated separately, with its own supported models and header requirement.

| Goal | Cache-preserving form | Beta header |
|---|---|---|
| Add or remove tools | `tool_addition` / `tool_removal` blocks | `mid-conversation-tool-changes-2026-07-01` or `inline-tools-2026-09-15` |
| Change instructions | `{"role": "system", "content": "..."}` message | None |
| Change effort | `{"role": "system", "content": [], "output_config": {"effort": ...}}` message | `mid-conversation-output-config-2026-07-01` |

The tool blocks and the instruction message both work on Claude Opus 5, 5.6, 5.5 and 4.8, Claude Fable 5, 5.1 and 5.2, Claude Mythos 5, 5.1 and 5.2, Claude Sonnet 5.6 and 5.5, and Claude Haiku 5.5. The effort message has a shorter list that omits Claude Opus 4.8, Claude Fable 5 and Claude Mythos 5, and its entry for Claude Haiku 5.5 is marked thinking on only.

A model switch has no such form. Caches are scoped to a model, so a request to a different model starts without the earlier entries. An agent that wants cheaper processing for part of its work should leave the main loop on one model and spawn a subagent for the cheaper sub-tasks.